A cleanup script that serves every bucket at a knitting-pattern marketplace starts erroring on one of them. It tries to permanently delete old object versions under `slab/`, and the requests are denied.

That bucket is the customer-owned storage for Enterprise Frontier Safeguards (EFS, in beta), where a Claude workspace's Sealed Safety Data is kept in the company's AWS account. The setup file's bucket policy denies permanent deletes of object versions under `slab/`. It also refuses any request made without TLS.

Lifecycle rules already do this housekeeping. Old versions under `slab/` and `media/` are deleted after 3 days, incomplete multipart uploads are stopped after 7 days, and leftover delete markers are removed. The script's version cleanup can skip this bucket.